**We'd like to warn owners before a security posture attestation lapses. Where is the expiry date in the Compliance API, and is the last day included?**

The security posture response has no end date field. It tells you only whether the attestation is in effect at evaluation time, through `attestation.state`, and that value is what decides. If an end date was saved, you can read it as `review_date` on the attestation activity.

The end date itself is not covered. An attestation ceases to be in effect at 00:00 UTC on that date, so one ending on March 10 is last in effect on March 9 in UTC. The state that reports a reached end date is `review_due`, unless `check_passing` or `setting_changed` also applies and takes precedence.